**I'm new to administering Claude Enterprise and want to try the Plugins API. Where does the key come from, and who makes it?**

The credential you need is an Enterprise Admin API key, and Anthropic's instructions for getting started have your organization's primary owner create it. The primary owner does this in Organization settings > API. If you are an admin but not the primary owner, ask that person to create the key. When it is made, it should carry the permissions that match your plans: `read:plugins` to view plugins, and `write:plugins` to publish, set versions, or change access. The Plugins API itself is available to eligible Claude Enterprise organizations.